**Keeping a long tool result in the conversation**

Claude Code can save a tool's text result to a file rather than leaving it inline. To keep a particular tool's text output inline up to a chosen character count, at most 500,000, a Python Agent SDK developer sets `maxResultSizeChars` on that tool's `ToolAnnotations`. The field is an integer that is `None` unless set, and it has no effect on results that include images. It is typed from SDK 0.2.140 and usable as a keyword on 0.1.55 through 0.2.139.

```python
from claude_agent_sdk import tool, ToolAnnotations


@tool("search", "Search the web", {"query": str},
      annotations=ToolAnnotations(maxResultSizeChars=200000))
async def search(args):
    return {"content": [{"type": "text", "text": f"Results for: {args['query']}"}]}
```